Graduate student Mei-Lin writes data-cleaning scripts for a climate research lab. A labmate told her that their coding assistant could now run quicker through the lab's Google Cloud setup, and she wanted to know whether the copy she installed months ago was recent enough to get it.

The feature is fast mode in Claude Code, which Anthropic's changelog announced as supported on Google Cloud on November 10, 2026. It comes with a version requirement: using fast mode on Google Cloud with Claude Fable 5.2 takes Claude Code 2.1.322 or later. If Mei-Lin's installed version is older than 2.1.322, she has to update Claude Code first.

The version is one condition among several. The support applies to Claude Fable 5.2 in the Global, US, and EU regions, and if Google Cloud refuses fast mode, Claude Code falls back to standard speed.